**Q: Which tools can I count on when a Claude Code subagent runs in the background?**

A background subagent, which is the default kind, keeps every MCP tool, and it keeps `SubagentHandback` if it reports through that tool. Among built-in tools, it keeps `Read`, `Grep`, `Glob`, `LSP`, `Bash`, `PowerShell`, `Edit`, `Write`, `NotebookEdit`, `WebFetch`, `WebSearch`, `TodoWrite`, `Skill`, `ToolSearch`, `EnterWorktree`, `ExitWorktree`, `Monitor`, `TaskStop`, `SendMessage`, `Artifact`, `ListPlugins`, `ListSkills`, `SearchPlugins`, `SearchSkills`, and `REPL`.

Check your version if you depend on `LSP`: before Claude Code v2.1.280, background subagents couldn't use it. `Agent` and `ExitPlanMode` have their own conditions, tied to the depth limit and to `permissionMode: plan`. Claude Code removes most other built-in tools, so don't rely on them.